Credit files with nothing in them no longer showed up in the ZIP archive or the **Download** menu of an organization's Analytics page once Claude for Government release 2026.12.16.1 shipped. The same release removed a time boundary from one export, which had previously stopped at the last 30 or 90 days. That export was **Credit top-ups**.